Tomas Reimers, co-founder of the developer platform Graphite, made a prediction about software development in Anthropic's Graphite case study. He said: "Our belief here at Graphite is 10 years from now, individuals aren't going to write software. LLMs will write the majority of the code, and they'll be guided by or collaborate with humans who connect their product to the outside world." LLMs are large language models.